Save as Artifact is an option on the grant options chart that Claude builds in a Claude.ai chat, available by hovering over the chart. It lets the user come back to the chart mid-season. The cycle is to submit a grant, tell Claude about it and have the chart redrawn with the new landscape, which makes the chart a working surface to return to as the season goes on.